**Design note: the impact of SEP-2596 on MCP implementers**

*Scope.* SEP-2596, the Specification Feature Lifecycle and Deprecation Policy, governs how Model Context Protocol features move among the Active, Deprecated and Removed states. It is a Process SEP, created 2026-04-17, with Final status. This note describes it as accepted, and later protocol changes are found in the current specification.

*Mandate.* Its direction was agreed on March 31, 2026 at the NYC maintainer meeting. The following day, April 1, 2026, the Core Maintainer meeting confirmed it with the line "formal versioning status and SDK deprecation cycle (direction agreed, mechanics TBD)."

*Compatibility.* Nothing in protocol behavior changes, because the SEP adds a process only. Two features are touched directly: the HTTP+SSE transport, and the `includeContext` values `"thisServer"` and `"allServers"` of `sampling/createMessage`. Each receives the Deprecated state and an earliest removal. Both had been informally deprecated with no removal date stated, which means implementers lose no time that they had been promised.

*Security.* The SEP identifies no implications. A governance change of this kind brings no new protocol surface, no transport, no authentication flow and no trust boundary. There is one indirect gain: should a feature later prove unsafe, the Expedited removal clause offers a predictable route to retire it. That clause lets Core Maintainers shorten the twelve-month minimum window for an active security risk, down to no fewer than ninety days.

*Implementation.* No reference implementation exists, as a process has nothing to implement in that sense. The concrete work consisted of specification edits for the two informal deprecations, which were to go straight into `draft/` upon the SEP reaching Final, with no separate implementation gate.